The Zoom plugin's reference "Forum-Derived Top Questions (Video SDK)", found in Anthropic's knowledge-work-plugins GitHub repository, gives two things to confirm if Zoom Video SDK joins fail: signature expiry and clock skew. The advice appears under its heading on signatures, which it labels a common failure point and says must be generated server-side.